A home-renovation estimator moves through phases. Its code swaps in new instructions and a pricing function when the homeowner reaches budgeting, and it prunes old room descriptions as the chat grows. On Claude Fable 5.2, those rewrites fail the prefix check, which rejects a `thinking` block with a 400 error when the `system` prompt, `tools` or messages before it have changed.

Both needs have replacements that leave earlier turns alone. Instruction and tool changes go into mid-conversation system messages, on the platforms where those are available. Context is trimmed with server-side compaction or context editing instead of hand pruning.

The same company's internal agent, built on the Claude Agent SDK, can stay as it is. Nothing changes when Claude Code, claude.ai, Claude Managed Agents or the Claude Agent SDK manages the conversation history.